**`.Select` isn't recognized on `response.Content`. Is my Anthropic package broken?**

*Our hand-written `.csproj` is very bare. This line from a Claude C# sample won't build:*

```csharp
foreach (var text in response.Content.Select(b => b.Value).OfType<TextBlock>())
```

Check the project file before suspecting the package. Anthropic C# SDK samples assume `ImplicitUsings`, a setting that `dotnet new console` turns on already. If your `.csproj` has no `<ImplicitUsings>enable</ImplicitUsings>` line, the `System` namespaces have to be imported by hand. `Select` and `OfType` come from `System.Linq`, and the samples rely on three more:

```csharp
using System.Linq;
using System.Collections.Generic;
using System.Threading.Tasks;
using System.IO;
```

Add whichever of these your code needs at the top of the file, alongside `using Anthropic;` and `using Anthropic.Models.Messages;`.